**Q: Zoom shared space channels: which scope lists them, which moves them, and do both have admin versions?**

Only the list scope has an admin version. The granular OAuth scopes reference in the Zoom plugin (Anthropic's knowledge-work-plugins repository) maps "List shared space channels" to `team_chat:read:list_shared_space_channels` or its `:admin` variant. "Move shared space channels" is mapped to `team_chat:update:shared_space_channels` alone. Among the Team Chat Shared Spaces endpoints in that reference, the move endpoint is the only one listed without an `:admin` variant. These are the three scopes involved:

```
team_chat:read:list_shared_space_channels
team_chat:read:list_shared_space_channels:admin
team_chat:update:shared_space_channels
```